**Update API Key (Claude API, beta)**

Update API Key is the beta endpoint of the Claude API for updating one of an organization's API keys. It is a `POST` request whose path ends in the ID of the key being updated:

```
POST /v1/organizations/api_keys/{api_key_id}
```

The placeholder `{api_key_id}` stands for that ID. Retrieve API Key shares the same path but is called with `GET`, so the HTTP method decides whether the key is read or updated.